After connecting or disconnecting an MCP, a user of the `product-legal` plugin from anthropics/claude-for-legal (Anthropic's GitHub repository) may want the plugin to notice the change without going through the full setup again. The availability of the launch tracker, document storage and Slack can be rechecked on its own, with the result written to `## Available integrations` in the plugin's CLAUDE.md config and no interview questions asked. The command for this is `/product-legal:cold-start-interview --check-integrations`.